**Giving everyone the same internal tools**

Samuel keeps a wiki page telling new hires how to connect Claude Code to the company's ticketing tools by hand, and half of them miss a step. He wants the connection to arrive on its own after sign-in.

A Claude apps gateway policy can provide MCP servers to the Claude Code clients it matches. Samuel sets `managedMcpServers` in that policy's `cli` block in `gateway.yaml`, or in its `code` block if the file uses that key. Matching developers get these remote servers, `http` and `sse` only, alongside those they add themselves.

Claude Code v2.1.259 or later is required on the gateway server and on clients, and earlier clients ignore the key. At boot, the gateway checks each entry with the same rules Claude Code applies on the client. If an entry fails a check, the gateway refuses to start and names the entry.